**Q: I have to strip prefills out of a dozen prompts because our new Claude model refuses them. Is there a standard recipe?**

Start the same way for all twelve: drop the final `assistant` message that you wrote (the prefill) so that `messages` ends with a `user` message. Then sort the prompts by what each prefill was doing in the Messages API request:

- If it forced JSON with a known shape, use structured outputs, which make the response follow a schema.
- If it forced some other format, describe that format in the system prompt, the request's `system` field.
- If it only cut the introduction, ask in the system prompt for a direct answer.

System prompt instructions don't guarantee how the response starts, so check the returned text in code.